To build traffic in a slow month, a sample brief for a vintage boutique proposes a mid-July flash sale of 15% off slower items. Two other kinds of offer accompany it: a multi-item bundle (jacket + tee + belt) discounted by a modest 5–10%, and a free styling guide or cleaning cloth for the first buyer. Together the three make up the "Recommended offers" list in the retail boutique example of the content-strategy skill in Anthropic's Small Business plugin.